The complete parsing example of the plugin-settings skill, in Anthropic's plugin-dev toolkit for Claude Code, does not exit on a bad setting. It prints a warning to stderr and resets the field to its default:

```bash
if [[ "$ENABLED" != "true" ]] && [[ "$ENABLED" != "false" ]]; then
  echo "⚠️  Invalid enabled value, using default" >&2
  ENABLED=true
fi

if ! [[ "$MAX_SIZE" =~ ^[0-9]+$ ]]; then
  echo "⚠️  Invalid max_size, using default" >&2
  MAX_SIZE=1000000
fi
```

`ENABLED` and `MAX_SIZE` hold the `enabled` and `max_size` fields of the settings file.